**When editing a credential on a Claude Tag Bundle, do I have to supply the secret again every time?**

The secret is required in two cases. An Update Bundle Credential request (`POST /v1/organizations/claude_tag/bundles/{bundle_id}/credentials/{credential_id}`) in Anthropic's beta organization API must include it when:

1. the update lets the credential match requests that it did not match before, or
2. the update changes a setting in `auth`.

Either condition alone triggers the requirement. Have the secret available before making such a change, because the Get Bundle Credential and List Bundle Credentials endpoints do not return it.